**Does "Require this organization in Claude Desktop" lock staff into our organization and keep other accounts out?**

It does less than that. The setting governs whether members who also belong to another organization must switch to yours when they sign in to Claude Desktop. People can still sign in with a different account, because the setting does not prevent that. The switch itself isn't certain either: device management or another organization's settings can stop it from happening.

You can read the current value through the Compliance API. GET `/v1/compliance/organizations/{organization_id}/settings` returns the organization's effective settings, where this one appears as the boolean `claude_desktop_organization_required`.